Priya maintains an inventory service and keeps a text file on her desktop with a few paragraphs describing the project. Each morning she opens Claude Code and pastes those paragraphs in before asking for anything, because otherwise Claude knows nothing about how the codebase is set up.

Claude Code has a built-in replacement for that habit: the CLAUDE.md file. It is a Markdown file that goes in the root of the project, and it gives Claude Code persistent memory about that project. Claude Code reads it automatically at the start of every session, so Priya no longer has to paste anything. It works like an onboarding script for the codebase. She moves her paragraphs into a file named `CLAUDE.md` at the project root and deletes the copy on her desktop.